**Q: Anthropic approved our company for Enterprise Frontier Safeguards and I've been told to "go accept it." Which screen is that on?**

Start in the Claude Console. As an Organization Admin, open the Programs page at platform.claude.com/settings/programs, find the **Enterprise Frontier Safeguards** card and click **Accept terms**. Should the card lack that button, use the Verification Portal: sign in at portal.anthropic.com, select your organization and click **Accept terms** there.

Before you click, know that Enterprise Frontier Safeguards (EFS) is in beta and that accepting has a side effect. The Compliance API turns on for your organization and for any other eligible organization linked to your Verification Portal profile. Accepting gives the organization access, but it doesn't turn EFS on for any workspace.